**The two pieces of state that survive a pause (Claude API, manual loops)**

When server-side tools exhaust the iteration limit of the API's sampling loop, the response stops with `pause_turn` and the application sends another request. A hand-written loop has to carry two things across that gap: the message history and the container ID. Losing either one fails in its own way.

The history has to contain every paused response. Suppose that response A makes a tool call and pauses, and response B begins with that call's result. A history that keeps B and discards A holds a result without its call, and the API answers with a 400.

The container is the sandbox in which code execution runs. A response carries a `container` when code execution is involved, and the dynamic filtering of the web tools counts as well. Once one has appeared, each later request should send the last `container.id` received as its `container` parameter. Some later responses have no `container`; the stored ID stays as it is in that case.

```python
if response.container:                  # never overwrite the ID with nothing
    container_id = response.container.id
```

A resume that omits the ID runs in a new container, where the files written before the pause no longer exist.

The parameter has two shapes, shown here in Python:

| Request | Value |
|---|---|
| Without Skills | `container=container_id` |
| With Skills | `container={"id": container_id, "skills": [...]}` |

In the Skills form the ID moves into an object beside the `skills` list, and the rule to use the most recent ID holds unchanged.